**Profile: how CircleCI adopted Claude internally**

CircleCI, which runs a CI/CD platform, regarded maintenance backlogs as a problem it had to solve for itself before it could credibly help customers. In those backlogs sit test optimization, build fixes and pipeline improvements, postponed while teams ship features. The company expects the pressure to rise, since AI tools produce code faster than teams can maintain it. Its eventual product response was Chunk, an agent meant to pick up routine maintenance and validate its own fixes before any human sees them.

The internal work with Claude began broadly. Staff in engineering, operations and go-to-market were all encouraged to experiment, using it for prototyping, iteration and analysis. "We encouraged teams to use AI to reimagine the art of what's possible," said JP Leblanc, CircleCI's SVP Engineering. He credited a single, robust platform for AI exploration with making adoption numbers soar.

Within engineering, Claude Code became the daily driver. Anthropic's case study of CircleCI reports that 90% of the engineering team used it and that daily usage had jumped 9x since structured adoption began.

One internal result was an AI-powered system for reviewing pull requests (PRs), built by a single team. The system does four things:

- It scans for code issues.
- It analyzes downstream SQL dependencies.
- It flags query optimizations.
- It generates impact summaries.

Deployment took weeks, where the same project would previously have required multiple quarters.